**Where is `DeleteWorkspace`?**

*I'm building a policy so contractors can't alter workspaces on Claude Platform on AWS. I planned to deny create, update, and `DeleteWorkspace`, but I can't find that last action. Will `Delete*` cover it?*

You can't find it because workspaces have no hard delete. Archiving is the only removal operation, through `POST /v1/organizations/workspaces/{id}/archive`, and its IAM action is `ArchiveWorkspace`. Since that name doesn't begin with "Delete", denying `aws-external-anthropic:Delete*` leaves archiving unblocked.

Shutting off every write route under `/v1/organizations/workspaces` takes a deny on these three:

```text
aws-external-anthropic:CreateWorkspace
aws-external-anthropic:UpdateWorkspace
aws-external-anthropic:ArchiveWorkspace
```